**Q: Going by its name, I figured `02_protocol_draft.md` is what Step 2 of the clinical-trial-protocol-skill produces. Correct?**

Not correct, despite the `02_` prefix. In the clinical-trial-protocol-skill from Anthropic's anthropics/healthcare repository, `02_protocol_draft.md` is the complete protocol, and it is concatenated in Step 4. Step 2 writes `02_protocol_foundation.md`. The markdown files in the skill's `waypoints/` directory, where it saves its work, line up like this:

```
waypoints/
├── 02_protocol_foundation.md            # Protocol sections 1-6 (Step 2)
├── 03_protocol_intervention.md          # Protocol sections 7-8 (Step 3)
├── 04_protocol_operations.md            # Protocol sections 9-12 (Step 4)
├── 02_protocol_draft.md                 # Complete protocol (concatenated in Step 4)
```

Step 4 therefore accounts for two files: its own sections 9-12, and the combined draft of the complete protocol.